The header value `files-api-2025-04-14` belongs to the beta period of the Claude Files API, and older PHP code sends it with file requests. Since the Files API is now out of beta, that code can move to `$client->files` and leave the header off. The move requires version 0.43.0 or later of the Anthropic PHP SDK.

```php
use Anthropic\Core\FileParam;

// No files-api-2025-04-14 header
$file = $client->files->upload(
    file: FileParam::fromResource(fopen('upload_me.txt', 'r'), contentType: 'text/plain'),
);
```